**Q: How long can an Agent Skill's description be? Is there a max?**

There is a maximum: the Agent Skills specification enforces a hard limit of 1024 characters on the `description` field in `SKILL.md`.

As for a good working length, a few sentences to a short paragraph is usually right. You are balancing two needs. The text has to be long enough to cover the skill's scope, because the agent relies on it to decide whether to load the skill. It also has to be short enough that it doesn't bloat the agent's context. Agents load the `name` and `description` of every available skill at startup, so the descriptions add up across many skills.